When another request alters a storage setting while yours is still running, the Claude API leaves the setting as it is and returns HTTP 409. This is part of the beta External Storage feature for buckets in an organization's own cloud account. The `field` string in the error details tells you which storage setting changed, and it sits beside the code `storage_changed_concurrently`. Together they make up `BetaStorageChangedConcurrentlyErrorDetails`:

```
BetaStorageChangedConcurrentlyErrorDetails object
  error_code: "storage_changed_concurrently"
  field: string
```